To know which API calls the retention and HIPAA statuses of Claude Managed Agents self-hosted sandboxes reach, look at the resources that this beta feature involves: the agent, the session, and the environment that queues it. HIPAA ineligibility covers all three, and so does ineligibility for zero data retention (ZDR), whose only exception is self-hosted Managed Agents under Legacy ZDR. The matching endpoints are `/v1/environments`, `/v1/sessions`, and `/v1/agents`.